# Glossary: who writes a tool and who runs it on Claude Platform

**Tool use.** Also called function calling, this Claude API feature lets Claude return a structured call to a function. Every tool belongs to one of three groups, set by two questions: who authored the schema (the description of the tool's inputs), and where the code executes.

**Your own tool.** The developer writes the schema, and the developer's application executes every call that Claude makes.

**Anthropic-schema client tool.** Anthropic publishes the schema, but execution stays in the developer's application, which sends the outcome back in a `tool_result` block.

**Server tool.** The call executes on Anthropic's infrastructure, so the application contains no handler code for it. Results arrive directly, with one exception: when Claude calls the server tool in the same group of parallel tool calls as one of the application's client tools.

**Tool search tool.** This server tool suits applications whose catalogs are very large. Claude can work with thousands of tools because it discovers them and loads them on demand.

**Advisor tool.** Also a server tool, it involves two models. The *executor* is the faster model that is producing the response. The *advisor* is a higher-intelligence model that the executor can consult partway through generation.

**Managed Agents toolset.** Claude Managed Agents comes with a built-in set of tools, and Claude uses it autonomously for the duration of a session. Managed Agents also accepts custom tools, which are added through that product's own method.